**Q: Whenever I ask an AI about my research I get bland, textbook-level replies. Why does that happen, and does Claude Academy cover a fix?**

According to AI Fluency for Scientists, a beta course on Claude Academy, AIs tend to give generic answers unless they have context about your work. The part of the course titled "Give AI the context and goals it needs" addresses this in two ways. It shows what an AI needs to know in order to be helpful, and it shows how to make that context persist between sessions. By the end of it you have an AI that already knows your research, your methods and your goals, plus five experiments to try with it.